**If I put `localhost` in Claude Code's sandbox allowlist, that only opens the normal web port, right?**

No. An entry in `sandbox.network.allowedDomains`, the list of hosts that sandboxed commands may reach without a prompt, matches every port when you give it no port. A bare `localhost` therefore matches every service running there, and the same is true of a bare IP address.

To narrow an entry, add the optional `:port` suffix, which limits it to that single port. For example, `api.example.com:443` covers only port 443 on that host, while `api.example.com` covers all of its ports. If you need only one service on a machine, write the port so that Claude Code doesn't pre-allow the others along with it.